Claude Tag informs running sessions when a Bundle is detached from their Slack channel or workspace: it tells them that their access changed. A Bundle is a named set of access, such as connectors, repositories, and plugins, with optional instructions for Claude. The notice doesn't guarantee a clean removal, since those sessions might keep the Bundle's plugins and instructions. Detaching is available through the Claude Tag API, a beta that only Claude Enterprise organizations can use.